**Q: I'm new to administering Claude Code. How do I make the "Default" choice in the model picker respect our list of approved models?**

Add `enforceAvailableModels: true` to your managed settings, the settings your organization delivers to users, next to a non-empty `availableModels` list. This example limits users to Sonnet and Haiku models, with the Default option included:

```json
{
  "availableModels": ["sonnet", "haiku"],
  "enforceAvailableModels": true
}
```

If you deliver managed settings through more than one source, deploy the two keys together in the highest-ranked managed source. One exception applies: sessions that go through the Claude apps gateway have their own procedure for starting on a model the policy allows, so follow that procedure for those sessions instead.